On a recipe-import service, a developer edited `.env` to load the outbound proxy for her agents and restarted Docker Compose, yet the proxy never appeared. Months earlier she had exported a list of Compose files in her shell profile to include an extra file of her own.

That export is the cause. When you enable `cma-egress`, the egress gateway of self-hosted Claude Managed Agents, a `COMPOSE_FILE` variable in the shell overrides the one in `.env`. She unsets the shell's variable. Then she adds her extra Compose file to the `COMPOSE_FILE` line in `.env`, which starts as:

```bash
COMPOSE_FILE=docker-compose.yml:docker-compose.egress.yml
```

She should not try to fix this by adding an `egress` section to `compose.config.yaml`. The file `docker-compose.egress.yml` sets the server's other `egress` settings, and the host list comes from `CMA_EGRESS__ALLOWED_HOSTNAMES` in `.env`. Running `docker compose up --build -d` then starts the stack.